The marketing team at Tomás's company built their own skills and uploaded several plugins while Claude Desktop ran on a cloud provider. Tomás administers the Claude Enterprise organization they are moving to, and he wants none of that work to be rebuilt by hand.

Two organization settings control this, and he turns them on before the migration. In **Organization settings > Plugins & skills > Policy**, he enables **User-created skills** and **Skill and plugin security scanning**. Skills migrate only with both on, whereas plugins and plugin marketplaces depend on **User-created skills** alone. Because the marketing staff hold a custom role, Tomás also opens **Organization settings > Roles** and grants that role the skills permissions. One exception overrides these settings: a HIPAA-ready organization migrates no skills, plugins, or plugin marketplaces.